Cancel a Message Batch (`POST /v1/messages/batches/{message_batch_id}/cancel`) in the Claude API does not guarantee that any request in the batch ends up canceled. When the batch's requests are non-interruptible, the cancellation may produce no canceled requests at all. The number that were actually canceled is reported in the batch's `request_counts`, and the individual results within the batch show which ones they were.